**A public beta announced on October 14, 2026**

Public beta was the availability stage that Anthropic gave, on October 14, 2026, for its new way of following Claude Platform agents in an observability tool. The feature in question was OpenTelemetry traces on the Claude Platform, covering Claude Managed Agents, the Messages API, and Anthropic SDKs. Anthropic announced it in an article titled "Agent observability on the Claude Platform."